The Configure Memory plugin, listed in the Claude marketplace, gives Claude two ways to draw on a user's Configure profile, the user's saved memory that goes with them between AI assistants. First, the user can ask Claude what is in the profile, and Claude shows it. Second, when the user wants help that depends on something they saved, Claude can search the profile for it.